**One call from question to finished reply in Go**

A command-line tool asks Claude a question, lets it use tools as needed, and has no interest in the intermediate messages. The beta tool runner in the Anthropic Go SDK, created with `client.Beta.Messages.NewToolRunner`, covers this with a single method that accepts a context and ends when Claude's final response exists. The program receives a `*BetaMessage`, with `Content` of type `[]BetaContentBlockUnion`, from `RunToCompletion`.

```go
message, err := runner.RunToCompletion(context.Background())
if err != nil {
    log.Fatal(err)
}
fmt.Println(len(message.Content)) // number of content blocks
```